Four separate model allow-lists clutter the config of a construction estimating product, one per hosting platform. They guard a mode where Claude prices hundreds of materials from a single script. The maintainer suspects most entries are duplicates.

That mode is programmatic tool calling in the Messages API, where Claude's code calls tools inside a code execution container (tool version `code_execution_20260120` or later). One base list of 15 models holds on the Claude API, Claude Platform on AWS, Claude Models on Google Cloud (Anthropic managed) and Microsoft Foundry (hosted on Anthropic):

- Claude Fable 5.2, 5.1, 5
- Claude Opus 5.6, 5.5, 5, 4.8, 4.7, 4.6, 4.5
- Claude Sonnet 5.6, 5.5, 5, 4.6
- Claude Haiku 5.5

Only the Claude Mythos entries vary. AWS lists none, Google Cloud and Foundry add Mythos 5.2, 5.1 and 5, and the Claude API adds those three plus Mythos Preview.